A security team that wants to resolve incidents sooner on average, surface the most critical signals through AI analysis, and gather normalized logs in one security data lake is describing outcomes listed in an Anthropic customer case study. The same list includes building trusted alerts, tailored to the customer and produced with low latency. These are the things that Panther, working with Anthropic and AWS, is said to enable for customers of its cloud security monitoring platform.